How each one gets started is what separates commands, agents and skills in Claude Code. A command is invoked by the user, an agent is spawned by Claude, and a skill is model-invoked, meaning that Claude uses it autonomously according to the context of the task. What a skill contributes is contextual guidance, which Claude works into its responses. This three-way comparison comes from `example-skill`, the reference template in the example-plugin of anthropics/claude-plugins-official.